**Why a disabled tool can turn on after an agent update**

A tool that was switched off can become enabled after an edit that never meant to touch it. In the Claude Managed Agents beta on Amazon Bedrock, this can happen when an update request leaves out the per-tool entry that disabled the tool. To avoid it, read the agent first and send back every toolset and entry that you want to keep, along with your change. The cause is that an update replaces the agent's `tools` field, and the disabling entry is part of a toolset's `configs` inside that field.